**Q: I'm granting a few developers access so they can run Claude Code through our Google Cloud project. Which IAM role do they need, and can I give them something narrower?**

For Claude Code on Google Cloud's Agent Platform (formerly Vertex AI), assign the IAM role `roles/aiplatform.user`. It includes the permission Claude Code requires, `aiplatform.endpoints.predict`, which is needed for both model invocation and token counting.

Narrower access is possible too. Create a custom role that contains only `aiplatform.endpoints.predict` and assign it in place of `roles/aiplatform.user`. The project itself also needs the Agent Platform API enabled and access to the Claude models you want, which you request in Model Garden.